An engineer on a freight-tracking assistant is writing the incident runbook. Under "our S3 bucket becomes unwritable" he has drafted: "No action needed, Anthropic stores the data on its side until we're back."

That line is wrong for Enterprise Frontier Safeguards (EFS, in beta on Claude Platform) with customer-owned storage on Amazon S3. When Anthropic can't write Sealed Safety Data, which EFS places in the customer's bucket, it retries the writes, and only for a limited time. It does not redirect the data to Anthropic-managed storage as a fallback. A long outage can therefore lose data. The runbook entry should direct the on-call engineer to restore the bucket as soon as possible, and to tell the Anthropic account team at once if writes have failed for more than about an hour.